A front-end developer is about to write her first Zoom App and needs two things: the package to build on and some example code at her level. The list of official Zoom repositories in the Zoom plugin for Claude (part of Anthropic's knowledge-work-plugins repository) covers both under its Zoom Apps SDK heading. The package is `appssdk`, at github.com/zoom/appssdk, described there as the Zoom Apps SDK NPM package. For the smallest starting point, `zoomapps-sample-js` is a Hello World Zoom App in vanilla JavaScript. If she prefers a getting-started workshop, that is `zoomapps-workshop-sample`. Once she is working in React and wants something beyond the basics, `zoomapps-advancedsample-react` is the advanced React sample. All four are official Zoom repositories under github.com/zoom.